Ten or more Indian languages was the coverage target for a Claude-powered court case helpline on WhatsApp that then worked in four: English, Hindi, Kannada, and Malayalam. Alongside that goal was a plan for closer integration with India's state court systems. Both were forward-looking plans, described in Anthropic's case study, and they belonged to Adalat AI, the legal-tech nonprofit that built the helpline.